A developer who wants Claude to be able to omit one key from a structured outputs response may try to flag that field as not required in the Java class. With the Claude Java SDK the attempt changes nothing, since any JSON schema derived from a class always lists all of its properties as required. The Jackson form that one would reach for is `@JsonProperty(required = false)`, and the SDK disregards its `false` value.